The freshness stamps agree, the unlabeled rows are counted, and still the breakdown misses the total. That is the puzzle facing a developer at a solar installer, whose job pulls a long Claude cost report by regional tag.

For Usage and Cost Analytics API reports by project or project tag (beta, header `analytics-usage-cost-2026-08-24`), matching `data_refreshed_at` timestamps on the report and on its ungrouped total leave two steps. First, he confirms that his job read every page of the report. Second, if it did, he sends both requests again, because results can change between pages.

The timestamp cannot warn him about such a change. Every page of a report repeats the first page's `data_refreshed_at`, so identical values across pages do not prove that the results stayed the same while he was paging.